# Troubleshooting: the Claude Code display flickers or the scroll position jumps

**Symptom.** While Claude is working in the Claude Code CLI, the terminal display flickers, or the scroll position jumps.

**Main fix.** Switch to fullscreen rendering mode by typing this at the prompt:

```
/tui fullscreen
```

The command changes the renderer and saves the choice as a preference. Your current conversation relaunches intact, and later sessions open in fullscreen too, unless a fullscreen start fails.

**What changes afterward.** Fullscreen mode moves scrolling inside Claude Code. You scroll with the mouse or with PageUp, and your terminal's native scrollback is no longer how you move through the conversation.

**A narrower fix for flicker alone.** You can keep your current renderer if two conditions hold: flicker is your only problem, and your terminal supports synchronized output but Claude Code doesn't auto-detect it. Emacs `eat` is one such terminal. In that case, set `CLAUDE_CODE_FORCE_SYNC_OUTPUT=1`, which stops the flicker without changing renderers. If the scroll position also jumps, flicker isn't your only problem, so use fullscreen mode.

**If the command prints an explanation and nothing switches.** Check whether you are in screen reader mode. The fullscreen fix doesn't apply there, because Claude Code always renders as plain scrolling text in that mode. The one exception is an attached background session. In any other session in screen reader mode, `/tui fullscreen` explains the situation instead of switching.